"What actually runs the agents underneath?" asked a solutions architect who was comparing vendors for a logistics company. He had seen several tools that host coding agents in the cloud and wanted to know, for Niteshift specifically, which parts it builds itself and which it takes from someone else.

Niteshift's Claude Marketplace listing answers this directly. According to the company, Claude and the Claude Code harness power its platform. A harness is the software around a model that runs it as a working agent. Niteshift says that relying on these two pieces lets it concentrate on its own part of the job: providing a reliable cloud dev environment that removes bottlenecks for agents. So the architect can record the split as Niteshift presents it: Claude and the Claude Code harness power the platform, and the cloud development environment is Niteshift's focus.